**Q: Before I instrument everything, how do call count, tokens and speed combine into the total wait for a multi-step Claude API job?**

The wall-clock time decomposes approximately like this:

```
task time = calls × time to first token + output tokens ÷ output speed + everything else
```

Time to first token is the delay before each response starts, output speed is tokens per second with thinking included, and "everything else" is time outside the model, such as tool execution and the network.

With made-up numbers: 6 calls at 1 second each give 6 seconds, 2,000 output tokens at 100 tokens per second give 20 seconds, and 9 seconds outside the model bring the total to 35. The equation is an approximation, so confirm any change by measuring it.